The use-case-triage skill of the ai-governance-legal plugin (anthropics/claude-for-legal) requires a NOT APPROVED result to give its reason as the specific red line, policy prohibition or registry entry that applies. Describing a version of the AI use case that could work is optional. The skill's example is a narrower version that keeps a human in the loop for every adverse decision and might clear the elevated tier. Claude is told: "Only include if genuinely true. Don't offer a workaround for every no."